**Scenario walk-through: the resolved event shows up first**

Consider a C# service built for the user profile events of organization webhooks, a Claude API beta. Anthropic doesn't send these events, since delivery isn't live, so this scenario follows the defined delivery rules.

Anthropic opens a restriction on a profile, and later the action's `expires_at` time passes. Expiry triggers `user_profile.enforcement_action_resolved`, just as Anthropic resolving the action would. Events might be late or out of order, so suppose the resolved event arrives before `user_profile.enforcement_action_opened`.

**A service that trusts arrival order** clears the restriction, then sets it, and ends up marking an unrestricted profile as restricted.

**A service that trusts the profile** reacts to both events identically. Events hold only IDs, so it takes `data.id` and retrieves the profile with `client.UserProfiles.Retrieve()`, the C# form of `GET /v1/user_profiles/{id}` (PHP uses `$client->userProfiles->retrieve()`). Anthropic sends an event only once the profile shows the change, so each retrieval reflects that change or a newer one:

1. After the resolved event, the restriction is absent from `enforcement_actions`.
2. After the late opened event, it is still absent, and the service leaves the profile clear.

Had an action remained open, its entry would supply `id`, `type` (`restriction` or `ban`), `reason`, `opened_at`, and `expires_at`, which is a time or `null`.

**A variation: the profile is deleted while restricted.** Deletion ends the action without a resolved event. If the late opened event then arrives, the retrieval returns `404`, which tells the service that the profile no longer exists.